`permissions.deny` in Claude Code is meant for files that hold API keys, secrets or environment values. When a file matches one of its rules, Claude Code does three things: it leaves the file out of file discovery and search results, it denies reads of the file, and it blocks the Edit and Write tools on the matching path. The protection has a limit. Other commands, for example a script that opens files itself, can still reach those files unless the sandbox blocks them.

```json
{
  "permissions": {
    "deny": ["Read(./secrets/**)"]
  }
}
```